Claude Academy links a person's learning to the Claude account, and the organization inside it, that was active when they authorized Academy. If a personal account was active, enrollments were recorded on it, and those enrollments and their progress stay there. To have future learning attributed to the company, the learner signs out of claude.ai, signs back in through the company's single sign-on (SSO), and re-authorizes Academy.